**Was Claude at Prosper Global only used for the community feedback system, or did other teams get anything out of it?**

Other teams benefited too. Claude's customer story on Prosper Global, a global humanitarian organization, centers on the Community Accountability Reporting Mechanism (CARM), the channel through which the people it serves can ask questions, make suggestions, or report problems. The story says the gains extend well beyond that one team. Emily Joy, a director on Prosper Global's corporate partnerships team, pointed to "the work that Claude has enabled that just wouldn't have been possible before." The examples given come from the monitoring, evaluation, and learning (MEL) side, including a research design and a market dataset analysis for Prosper Global's Sudan research.